**Q: I keep several editor windows and some scripted Claude Code runs going on one machine, plus hosted sessions. Did 2.1.275 cut down on any repeated work there?**

It did in two places. The first is plan-usage reads. In Claude Code 2.1.275, editor windows and non-interactive sessions on one machine share a read made in the last minute, instead of each one calling the usage endpoint.

The second concerns hosted sessions. If a permission prompt is unanswered when the container restarts, the session now keeps that prompt up after the restart instead of asking again.